**Does Calendly's Claude integration have anything for seeing when a user is busy, or what their availability schedules look like?**

It does. Three user availability tools appear on Calendly's listing in the Claude marketplace:

```
availability-list_user_availability_schedules
availability-get_user_availability_schedule
availability-list_user_busy_times
```

By name, the first lists a user's availability schedules, the second gets one schedule, and the third lists the user's busy times. All three start with `availability-` and use a list or get action. They are distinct from the listing's Event Type availability tools, which start with `event_types-` and include `event_types-update_event_type_availability_schedule`. The word `user` in each identifier marks the three above as the user-level group.